**`kms_arn` in an AWS external key**

`kms_arn` is the `provider_config` field that carries the ARN of an AWS KMS key when that key is registered as an external key for a customer-managed encryption key (CMEK) on Claude Platform. It sits beside `"type": "aws"`. The Admin API call in the Python SDK also passes a display name in `display_name` and `geo="us"`.

```python
client = anthropic.Anthropic()

external_key = client.organization.external_keys.create(
    display_name="<friendly-name>",
    geo="us",
    provider_config={"type": "aws", "kms_arn": "<key-arn>"},
)
```